Polar Analytics, a plugin in the Claude marketplace, connects Shopify, Meta, Google, Klaviyo and 45+ other data sources. Its listing says that these sources feed into a unified semantic layer, meaning one shared layer in which the data carries consistent meanings. Three features come with that layer: validated metrics, custom business rules and cross-platform attribution, which is the assignment of credit for results across different platforms.